**If I tell Claude Fable 5.2 to push through obstacles, won't it bulldoze files I marked off limits?**

Anthropic's suggested "Finishing work" system prompt text, which discourages early stopping, draws that line explicitly. Errors and timeouts are to be worked through, while deliberate blockers get this instruction:

```text
If someone clearly decided something is a hard blocker, such as a file marked not to be touched, access that was intentionally withheld, or a safety guardrail, leave it alone, say plainly what you found, and look for another safe way to finish the task.
```

The text calls an early stop very rarely merited, and names two cases: the task can't advance without user input, or the blocker is deliberate. It also states that the need for confirmation on risky or destructive actions still stands.